**Linked platforms page**

The Linked platforms page (`https://platform.claude.com/keys/linked-platforms`) in the Claude Console is where a customer manages apps connected through Linked billing, the Claude Platform beta feature that bills an app's Claude API requests to the customer's organization. A member with the Admin or Billing role can see what an app has cost this month and set a spend cap, a monthly US dollar limit for that app. Unlinking takes three steps: click the app, click **Unlink**, and confirm in the dialog box.